Which UI framework a Windows application uses decides how it connects to the Zoom Video SDK. The two C# options need a C++/CLI wrapper around the native library: with BitmapSource for WPF, and with raw data for WinForms. A native Win32 application instead takes the direct SDK route with the Canvas API. This three-way mapping is given by the `video-sdk/windows` skill in the partner-built Zoom plugin for Claude.